**I connected Linear to Claude Tag from one channel's page, and now a second team wants it. Do I have to enter the token again for their channel?**

No, you can extend the credential you already have. Connecting from a workspace's or channel's page adds the credential to that place only, and a credential added to a workspace reaches every channel in that workspace. To use it elsewhere, open the Linear connector's page in Claude Tag and go to **Assign access**. Pick the credential in the row for each place that should have it. If the second team's channel isn't listed there yet, select **Add place** to add it.